**Tracking down where a feature lives**

Suppose you need to know where login is implemented in a project. Precise wording and the project's own domain terms help Claude Code with this kind of search. You might begin with "find the files that handle user authentication", follow up with "how do these authentication files work together?" to see how the parts connect, and finish with "trace the login process from front-end to database" to follow execution. Moving from files to interactions to flow is the Claude Code recipe for finding relevant code.